Three Google Cloud projects power a video-game studio's moderation service, all calling Claude Models on Google Cloud (Google managed). The studio sells the service to other game publishers and wants every request attributed to the right publisher.

User profiles do that, with the request carrying the ID of the end customer's profile. For the Google-managed platform the setup runs as follows:

1. Choose the organization that creates the profiles. It is an organization on the Claude API, or alternatively one on Claude Platform on AWS.
2. Link each Google Cloud project that sends user profile IDs to that organization. If all three projects send IDs, all three need a link first.
3. Tell the Anthropic account team which projects were linked.

That organization's credentials serve only to manage the profiles, and requests to Claude keep using Google Cloud credentials. The studio should choose the organization carefully, because it can't unlink a project itself.